**"Invalid status" error on join (Zoom RTMS SDK)**

"Invalid status" is an error that `client.join(payload)` can raise in the Zoom RTMS SDK. It means the SDK is still cleaning up from a previous session. The Zoom plugin's RTMS troubleshooting guide suggests catching the error and retrying after a delay, which is 2 seconds in its example:

```javascript
try {
  client.join(payload);
} catch (error) {
  if (error.message?.includes('Invalid status')) {
    console.warn('SDK cleaning up, retrying in 2s');
    
    setTimeout(() => {
      client.join(payload);
    }, 2000);
  }
}
```